**`requires_action` and new messages**

`requires_action` is the stop reason a Claude Managed Agents session (beta, header `managed-agents-2026-04-01`) reports when it goes `idle` because no thread is working and a thread waits on your client. In that state, sending a `user.message` returns 400. Answer the waiting tool calls first, then send the message. This comes up after an interrupt, when a workflow run's thread may still hold a call and you want to tell the agent to stop or continue its runs. One exception applies: a session with async tools can accept the message.